Yusuf tried to reach a node from inside the proxy's container, got a certificate error, and marked the host as blocked. That reading is backward.

When testing the NetworkPolicy around the Claude Code self-hosted Agent Proxy's pod, a certificate error shows that the connection gets through. The test runs `curl` from the proxy's container against an open HTTPS port on a host that should be blocked, such as `10250` on the node:

```bash
curl --noproxy '*' --connect-timeout 5 https://<node-address>:10250
```

Yusuf's result means the check failed, since the proxy's container shouldn't connect to any address of its own node. A failed check calls for fixing the policy and applying it again. Some network plugins still let a pod reach its own node, so when the node's address answers, as it did here, he also checks the plugin's settings.